Two things in a Claude API request trigger a 400 error on a model without async support: the `wait_20261101` tool, and a `tool_result` block marked `status: "running"`. Both relate to answering a slow tool call at once and sending its result afterward. Models that do support this can still have such requests rejected, for example when the call can't be async or when the organization has HIPAA readiness enabled. The feature is async tools, and the Claude Models API flag that reports it per model is `async_tools.supported`.